**Q: If I send a few wide shots of a space, the proposal-builder skill has Claude ballpark the square footage for my quote, right?**

No. The skill, in Anthropic's Small Business plugin, tells Claude never to derive a quantity from a photo unless something of known size is in frame. It says square footage estimated from a photo is "the single most common way a job goes underwater." Claude is also told to state what each photo contributed and what it left open, as in the skill's example:

```
Photo 3 shows a Carrier 48TC rooftop unit, nameplate legible, visible rust at
the base pan. Age not determinable from the plate. Roof access appears to be
ladder-only — confirm, because a crane changes the number materially.
```